**File, search, execution and web tools in the Claude Agent SDK**

The Claude Agent SDK (Python and TypeScript) includes these built-in tools, among others:

- `Read`, `Edit` and `Write` are the file operations: they read, modify and create files.
- `Glob` finds files by pattern, and `Grep` searches content with regex.
- `Bash` runs shell commands, scripts and git operations.
- `WebSearch` searches the web, and `WebFetch` fetches and parses pages.

All of them are the same tools that Claude Code uses.